**Q: I wiped a laptop's Claude Desktop data by mistake. We run it in third-party mode. Can I pull the user's old conversations back from somewhere?**

Probably not. Claude Desktop on third-party (3P) keeps conversation history on the device, and when you delete it there, it can't be recovered. Two exceptions exist. SSH remote sessions also have their conversations on the remote host, so those can survive a local wipe. And if anyone made an export or a copy of the data before the deletion, that export or copy still holds what it captured. Check whether either exception applies to this user. If neither does, the history is gone. Before the next reset, find out whether the user needs an export or copy first.